The claude.ai organization plugin settings let an administrator add a Claude Code plugin marketplace hosted on GitHub Enterprise Server (GHES), on Team and Enterprise plans, when three conditions are met. The person needs the Owner role in the Claude organization, or a Claude Enterprise custom role whose **Libraries** permission is **Can manage**. Their own GitHub Enterprise account must be connected to Claude and have read access to the marketplace repository. The GitHub App from the GHES admin setup must be installed on that repository. While adding the marketplace, select the GHES instance as its source.